Owen, a third-year student, must log a date for an unusual filing that his clinic rarely handles. His state's reference table of typical ranges is in place, but it has no row for this kind of deadline. He wonders whether the entry will be refused.

It will be accepted. The `deadlines` skill in the legal-clinic plugin of Anthropic's claude-for-legal repository checks entered dates against plausibility bands, which are typical ranges per deadline type. When no band is known for a given `type:`, as with an unusual filing or a non-standard deadline, the skill skips the sanity check, writes the entry, and notes in the `warnings:` field that no plausibility band applies. This differs from a band file missing for the whole jurisdiction, which triggers a hard stop at cold-start. Owen's calculation remains his and his supervisor's to get right.